A graduate student wants to package her Zoom meeting program in a container, and she needs to know which base system and packages to start from so that the image builds unattended. The Ubuntu Dockerfile in the Zoom plugin's Meeting SDK Linux reference (anthropics/knowledge-work-plugins) starts from `ubuntu:22.04` and sets `DEBIAN_FRONTEND=noninteractive` to prevent interactive prompts. It then installs build tools, the X11/XCB libraries that the SDK requires, supporting libraries such as libdbus and libglib, curl and OpenSSL packages, pkg-config and PulseAudio, the audio support.

```dockerfile
FROM ubuntu:22.04

# Prevent interactive prompts
ENV DEBIAN_FRONTEND=noninteractive

# Install dependencies
RUN apt-get update && apt-get install -y \
    build-essential cmake \
    libx11-xcb1 libxcb-xfixes0 libxcb-shape0 libxcb-shm0 \
    libxcb-randr0 libxcb-image0 libxcb-keysyms1 libxcb-xtest0 \
    libdbus-1-3 libglib2.0-0 libgbm1 libxfixes3 libgl1 libdrm2 \
    libcurl4-openssl-dev openssl ca-certificates pkg-config \
    pulseaudio pulseaudio-utils \
    && rm -rf /var/lib/apt/lists/*
```